**What's the command for making Claude search my chat history? And do I have to enable it first?**

You don't need a command. On Claude's paid plans (Pro, Max, Ultra, Team, and Enterprise), chat search is enabled by default once it has been rolled out to your account, and you use it by asking in ordinary language. Try "What did we discuss about [topic]?", "Can you find our conversation about [subject]?", or "Let's continue where we left off with [project]."

The searches use Retrieval-Augmented Generation (RAG) to pull together context from your earlier conversations. You can tell when one has happened, because each search of your past chats appears as a tool call in the current chat.